Sailors using a passage-planning app get extended reasoning for route questions and none for quick knot lookups. The app runs on Claude Opus 5.5, which preserves previous-turn thinking blocks by default, so its developer is puzzled that the conversation keeps missing the prompt cache.

Two separate rules are involved on the Claude API. Whether earlier thinking blocks stay in context depends on the model. Switching thinking on or off between requests invalidates the messages cache on all models, Claude Opus 5.5 included.

Leaving thinking on and varying the top-level `output_config.effort` would not help, because an effort change behaves the same as changing thinking parameters. On models that render the thinking configuration ahead of tools and system, those caches are invalidated too. Pin thinking and effort per route. Where effort must move mid-chat, Claude Opus 5.5 supports a cache-preserving system message behind the `mid-conversation-output-config-2026-07-01` beta header.